**What every delivered MCP event must contain**

Every event delivered through the Model Context Protocol (MCP) Events extension (SEP-3415, Final, created 2026-10-05) identifies the upstream event, states its type, says when it happened and carries a payload. Those four mandatory parts are the string `eventId`, the string `name`, the ISO 8601 string `timestamp` and the object `data`. The payload in `data` follows the JSON Schema that the event type publishes as `payloadSchema`. Protocol and extension metadata goes in the optional `_meta` object, which that schema does not govern. These fields belong to the `EventOccurrence` type.